`scope_id` is a query parameter on `GET /v1/files`. Set to a session ID, it makes the request list the files associated with that Claude Managed Agents session. Managed Agents is in beta, and this listing request sends three headers: `x-api-key`, `anthropic-version: 2026-10-21` and `anthropic-beta: managed-agents-2026-04-01`.

```bash
curl "https://api.anthropic.com/v1/files?scope_id=$SESSION_ID" \
  -H "x-api-key: $ANTHROPIC_API_KEY" \
  -H "anthropic-version: 2026-10-21" \
  -H "anthropic-beta: managed-agents-2026-04-01"
```

In this cURL command, `$SESSION_ID` stands for a value such as `sesn_abc123`.